A warehouse systems lead is asked by his manager whether the inventory agent runs by itself on a timetable or only when someone starts it, and when it will run next.

The answer sits in the read-only `schedule` attribute of the `anthropic_beta_deployment` data source, in the Anthropic Terraform provider (`anthropics/anthropic`, public beta). The data source reads a Claude Managed Agents deployment, an agent bound to what it needs to run autonomously. Its `schedule` is a recurring cron schedule. When the attribute is present, scheduled execution is enabled; when it is null, the deployment is manual-only. The cron variant also includes computed timestamps for the next fire times and the last run, which covers the manager's second question.

```hcl
output "inventory_schedule" {
  value = data.anthropic_beta_deployment.inventory.schedule
}
```